Next-best-action follow-up after a client meeting, with no drafting required, can be produced from a meeting drawn from a meeting-intelligence tool or CRM such as Zocks or Wealthbox. Preparation beforehand starts from a household name or email plus a timeframe (quarterly, annual or ad hoc) and yields a complete client review prep document. Claude for Financial Advisors, a plugin for Claude Cowork, names these two skills post-meeting and pre-meeting respectively.